**Checklist before opening a pull request against anthropic-sdk-go**

Each item matches something that `REVIEW.md` in the Anthropic SDK for Go repository tells reviewers to report as Important.

**Description and scope**
- Every new public name, parameter and option is listed in the PR description.
- No behavior change still applies with the PR's feature switched off.
- Nothing violates the repository's `CLAUDE.md`. A reviewer who finds a violation quotes the rule.

**Names**
- New hand-written public names in PascalCase or camelCase put initialisms in capitals (`APIKey`, `UserID`), except an initialism that starts a camelCase name.
- Product names that aren't initialisms keep their capitals (`GitLab`).
- A name is exempt if it overrides or implements an existing one, or is the same option on another client.

**Tests and duplicates**
- Each behavior change has a test that fails before it and passes after.
- A fix to logic that exists more than once reaches every copy.
- A hand-written list of fields, variants or names that generated code also carries has a tripwire test wherever a missed member would cause a bug.

**Runtime checks**
- Where the code could go on without it, the PR adds no runtime check of an API response, including a model's tool input, and no runtime type check of input the caller's types cover. Robustness, idiom and a clearer error for a value that would fail anyway don't justify one.
- The rule leaves room for a null check on an optional value, a value that decides a security or permission question, and a tool runner parsing a model's tool input into the tool's declared type. It also permits reading into an error body that may not be an object where the read would otherwise throw, with the fields it reads passed through as-is.